The engineer behind a recipe planning assistant logs in to his server after a session and finds that the folder holding a user's saved dietary preferences has vanished. He begins writing a backup script, convinced that the preferences are lost.

They are not lost. With self-hosted sandboxes in Claude Managed Agents (beta), the directories under `/mnt/memory/<store>/` are local copies of the session's attached memory stores. The worker, the process that runs the agent's tools on his host, creates them at the moment it claims a session. It removes them in two situations: when it finishes with that session, and when he stops the worker gracefully.

That cleanup deletes the local copies only, and the memories remain in the store. A missing directory after the session is the expected state, so he needs no script to rescue the folder from the cleanup.